`model`, `max_tokens` and `messages` are the fields in the JSON body of a basic cURL request to the Claude Messages API. `messages` is an array, and each of its objects has a `role` and a `content`. The body is passed with cURL's `-d` option:

```bash
curl https://api.anthropic.com/v1/messages \
  -H "Content-Type: application/json" \
  -H "x-api-key: $ANTHROPIC_API_KEY" \
  -H "anthropic-version: 2026-10-21" \
  -d '{
    "model": "claude-opus-5-6",
    "max_tokens": 16000,
    "messages": [
      {"role": "user", "content": "What is the capital of France?"}
    ]
  }'
```

Here the model is `claude-opus-5-6` and `max_tokens` is 16000.